**A one-hour idle timeout for streaming through Claude apps gateway on AWS**

Claude apps gateway, which sits between Claude Code sessions and Claude models, has a streaming keepalive, and the worked ECS Fargate example gives the load balancer's idle timeout a margin above it. The internal Application Load Balancer starts at 60 seconds, and the example lengthens that to one hour, or 3600 seconds. The change is made with `aws elbv2 modify-load-balancer-attributes` on the key `idle_timeout.timeout_seconds`, with the load balancer's ARN stored in `$ALB_ARN`:

```bash
aws elbv2 modify-load-balancer-attributes --load-balancer-arn "$ALB_ARN" \
  --attributes Key=idle_timeout.timeout_seconds,Value=3600
```